A legal team looking to link Claude with its legal research, document management, and contract tools does so through plugins, and Anthropic says these are gathered in a single place for browsing. The purpose is to connect Claude to the set of tools the team works with. The Claude for legal teams page describes this under the title "Connect Claude to your legal ecosystem".